**Q: My question in Claude's analytics chat spins for ages, and sometimes I get raw data with no chart. We're a big company. What should I do?**

Give it some time first. In analytics chat, the Enterprise plan feature that answers questions about your organization's Claude usage, queries can take up to two minutes for large organizations.

If a query repeatedly times out or shows raw data instead of a chart, try a shorter date range. The default window is the last 30 days, and you can narrow it by naming a period in the question, such as last week. Your other option is to contact support, including a screenshot of the result.